# The message history as a record of tool versions

A Claude API conversation that replays `thinking` blocks depends on its past staying fixed. Each block's `signature` records the conversation before it, and on replay the API runs a prefix check to confirm that this earlier part is unchanged. The beta `inline-tools-2026-09-15` lets the tool set evolve under that constraint. The `tools` array stays as the first request sent it, and each later change arrives as one appended `role: "system"` message. Because nothing already sent moves, earlier thinking keeps verifying.

Read from top to bottom, these messages form a version history for each tool name:

- A `tool_addition` block that carries a full definition under a new name introduces a tool.
- A `tool_addition` under an existing name with a different definition replaces that tool from that message onward. With an identical definition it changes nothing, which makes it safe to send again on a retry.
- A `tool_removal` block withdraws a tool by reference.

Old versions are superseded, never erased. A replaced or withdrawn definition remains in the history, and two consequences follow. First, rewording or deleting a definition message that was already sent counts as an edit like any other. Second, if that definition used a dated tool `type` that needs its own beta header, the header goes on every later request of the conversation, even after the tool is gone.

One header covers both styles of change. `inline-tools-2026-09-15` enables changes by value (the definition travels in the message) and changes by reference (the message points to a tool), so `mid-conversation-tool-changes-2026-07-01` does not need to accompany it. The placement rules are the same as before, including the rule that a tool change cannot come directly after a paused assistant turn.